`event.type` is the first value to branch on when the Python SDK streams a Claude Messages API request with threshold compaction, the beta feature that summarizes older context at a token threshold. For `content_block_start`, `event.content_block.type` reads `"compaction"` or `"text"`. For `content_block_delta`, `event.delta.type` reads `"compaction_delta"` or `"text_delta"`.

```python
import anthropic

client = anthropic.Anthropic()
messages = [{"role": "user", "content": "Help me build a web scraper"}]

with client.beta.messages.stream(
    betas=["compact-2026-01-12"],
    model="claude-opus-5-6",
    max_tokens=16000,
    messages=messages,
    context_management={"edits": [{"type": "compact_20260112"}]},
) as stream:
    for event in stream:
        if event.type == "content_block_start":
            print("Block:", event.content_block.type)
        elif event.type == "content_block_delta":
            print("Delta:", event.delta.type)
```